Hana is writing unit tests for a service that behaves differently depending on whether her organization's Compliance API is on. The tests must run offline, so she needs a realistic stand-in for the reply that the real call would give.

The call in question is the Claude API's Get Compliance Settings endpoint, `GET /v1/organizations/compliance_settings`. For an organization with the Compliance API enabled, a successful response has status 200 and this body:

```json
{
  "state": {
    "type": "enabled"
  },
  "type": "compliance_settings"
}
```

She can use it verbatim as her fixture. The top-level `type` identifies the object as Compliance Settings, and the nested `state` object carries the actual answer. For the opposite test case, `state` takes its other form, `{"type": "disabled"}`, and the top-level `type` stays `"compliance_settings"`.